Kwame, a controller, inherited a forecasting workbook from a colleague who has left. He suspects a broken formula somewhere, and he is unsure whether to check one suspicious block of cells or the whole file.

The `audit-xls` skill, part of the Model Builder plugin in the Claude marketplace, handles either case. It audits a spreadsheet for formula accuracy, errors and common mistakes, and it can work at three scopes: a selected range, a single sheet, or the entire model. Kwame could begin with the suspicious cells as a selected range, widen to the sheet that holds them, or have the full workbook reviewed. An audit of the entire model includes financial-model integrity checks, such as whether the balance sheet balances, so that scope suits a workbook whose history he does not know.